A test customer is the starting point for a developer learning to connect a customer's Claude organization to an OAuth app and bill Claude API requests to it. Under this arrangement, known as Linked billing, the customer approves the app and their organization pays for the usage. Claude Platform OAuth, which it belongs to, is prerelease Beta Service software that might not be suitable for production use. Developers who want instructions for linking and billing, with the test customer coming first, will find them in Anthropic's guide titled "Link and bill a customer".